**Gateway authentication for inbound requests**

A gateway placed in front of the agent container is where inbound authentication belongs when you host the Claude Agent SDK yourself. The gateway authenticates callers before their requests travel any further, so the agent receives requests that are already authenticated. Validating user tokens should not be the agent's responsibility. This concern is distinct from the Anthropic API key that the SDK's subprocess uses and from credentials for outbound tools.